An orchestra's operations lead assumed that limiting Claude around outsiders would affect only the outsiders. Then a visiting conductor joined the season-planning channel as a Slack guest, and Claude stopped answering the librarian and the stage manager too.

That is how the guest policy works in Claude Tag. The setting, `guest_policy` in the Claude Tag API (beta, and only for Claude Enterprise organizations), decides what Claude does while a Slack guest is in the channel, and it applies for everyone there for as long as the guest is present. Under `{"type": "restrict"}`, the value used when no level sets one, Claude doesn't answer.

Counting guests isn't a complete test. If the orchestra shares a channel through Slack Connect or across an Enterprise Grid, the policy's guest restrictions can apply there even with no guest in the channel.